The Compliance API's Activity Feed provides organization-wide activity events. A Claude Console organization has two admin credentials, a Console Admin API key and a token with the `org:admin` scope, and only the key reads the feed. This is one of the few places where the two differ, although both manage the whole organization.